`processing_status` is the batch attribute to watch when polling the Claude API's Message Batches API from the Anthropic Python SDK. A batch, a group of asynchronously processed requests, is finished once the value is `"ended"`. The loop below fetches the batch with `retrieve`, checks the value and sleeps 60 seconds between calls; `message_batch` is the object returned when the batch was created.

```python
import time
import anthropic

client = anthropic.Anthropic()

while True:
    batch = client.messages.batches.retrieve(message_batch.id)
    if batch.processing_status == "ended":
        break
    time.sleep(60)
```